`managed-agents-2026-04-01` identifies the beta that includes custom tools in self-hosted sandboxes, part of Claude Managed Agents. With this feature, a worker in your sandbox runs tools you implement or wraps an MCP server on your network. The value is the feature's beta header. Its status is beta on the Claude API and beta on Claude Platform on AWS.